Tomorrow's crossword clues are done: an agent wrote them to a text file during its run, and the puzzle site's developer has found that file's ID. What remains is a shell command that puts the text on the laptop's disk, ready for the layout tool.

For a file from a Claude Managed Agents session, the contents are served at `/v1/files/$FILE_ID/content`. A cURL `GET` to that URL needs the API key and version headers, and `-o` names the local file to write:

```bash
curl "https://api.anthropic.com/v1/files/$FILE_ID/content" \
  -H "x-api-key: $ANTHROPIC_API_KEY" \
  -H "anthropic-version: 2026-10-21" \
  -o downloaded_file.txt
```

`$FILE_ID` identifies the one file to fetch, and the clues land in `downloaded_file.txt`. This download sends no `anthropic-beta` header. The earlier step, listing a session's files with `GET /v1/files?scope_id=$SESSION_ID`, does send `anthropic-beta: managed-agents-2026-04-01`.